`revive-quiet-leads` is a skill in the Lead Follow-Up for GoHighLevel plugin from MakeBox. It finds GoHighLevel leads who stopped answering and writes one short message for each, aimed at bringing that lead back. The messages are sent only after approval. It applies when someone asks about cold, dead, old or ghosted leads.